Private, deleted, and unnamed projects share one trait: the lookup for `chan_` project IDs returns no name for them. Code that labels rows from the Usage and Cost Analytics API on Claude Platform (beta header `analytics-usage-cost-2026-08-24`) should allow for IDs that stay unmatched. Go code sees `""` in `ProjectName`, Java code sees `Optional.empty()` for `projectName`, Python sees `None`, and Ruby sees `nil`. All of these are the `null` value of `project_name` from Get Project Usage.